# Troubleshooting errors from the Compliance API chat list

These entries cover `GET /v1/compliance/apps/chats` (List chats), which is available to Claude Enterprise organizations only.

**403 Forbidden.** Check the key prefix. Admin API keys (`sk-ant-admin01-...`) are refused with 403 on the chat, file, project, and attachment endpoints. Use a Compliance Access Key (`sk-ant-api01-...`) created in claude.ai, the only key type that can carry the required scopes. Retrieval needs `read:compliance_user_data`, and a delete call also needs `delete:compliance_user_data`.

**400 after changing the sort order.** In organization-wide queries, meaning those without `user_ids[]`, a pagination cursor is opaque and tied to the sort key that produced it. An `after_id` obtained under `order_by=created_at` is rejected under `order_by=updated_at`, and the reverse also holds. Keep each cursor with the `order_by` value it came from.

**400 with `user_ids[]` and `order_by=updated_at`.** Queries filtered to users, which take 1–10 IDs, always sort by `created_at`. Remove the `order_by=updated_at` parameter, or drop `user_ids[]` and list organization-wide.

**400 with `user_ids[]` and an `updated_at.*` bound.** This pairing is deprecated and is rejected after September 22, 2026. To track particular users by update time, walk the organization-wide list with `order_by=updated_at` and select their chats from what it returns.

## Other constraints to check in an organization-wide request

- Time bounds have to match the sort key. `updated_at.*` bounds go with `order_by=updated_at`, and `created_at.*` bounds go with the default `order_by=created_at`.
- `before_id` is not supported, so paging runs forward only.
- `project_ids[]` is not available. That filter works only alongside `user_ids[]`, and the user-filtered form is also the one that supports `before_id`.